Turning on fast mode in a cloud session of Claude Code on the web is done from the model menu in the composer, according to the Claude Code 2.1.281 changelog. Not every user sees the option, because it shows only if the plan includes fast mode and the chosen model supports it. The control added there is the Fast mode switch.